Release manager Fatima guards `main` and several release branches. A teammate wants Claude to repair failing dependency-bot pull requests, and she asks whether its pushes are confined to the pull request's own branch.

They aren't. A PR Steward session can push to any branch in the repository that GitHub lets the Claude GitHub App push to. PR Steward is the Claude service that pushes commits to pull requests and attempts to fix failing checks, and GitHub branch rules are the way to protect a branch from those pushes.

Before the bot is listed in `.claude/skills/steward/SKILL.md`, Fatima adds branch rules to the default branch and to each release branch. She then checks the bypass lists. The Claude GitHub App stays off them, and so does the git identity of any self-hosted environment's runner. Adding branch rules requires admin access to the repository.